A release engineer already publishes build outputs to an internal web server and wants to ship a plugin the same way, as a downloadable file with a checksum. Claude Desktop on 3P (third-party) supports this through an HTTPS-hosted plugin marketplace, a `marketplace.json` catalog served as a static file.

He packages the plugin as a zip archive, with the plugin and its `.claude-plugin/plugin.json` at the archive's root. Then he lists the archive's `url` and `sha256` in the catalog, filling in the 64-character hex SHA-256 of the zip:

```json
{
  "name": "acme-internal",
  "owner": { "name": "Acme IT" },
  "plugins": [
    {
      "name": "expense-policy",
      "description": "Answers questions about Acme travel and expense policy",
      "source": {
        "source": "archive",
        "url": "https://plugins.acme.example.com/claude/expense-policy-1.3.0.zip",
        "sha256": "<SHA-256 of the zip>"
      }
    }
  ]
}
```

The archive and `marketplace.json` are served from the same HTTPS origin.